**Managed Agents, dynamic workflows: when a run ends, where do I see which run it was and how it ended?**

Both values are on the `workflow_run.status_ended` event in the session's event stream. In Claude Managed Agents (beta), `event.workflow_run_id` identifies the workflow run, and `event.result.type` says how that run ended. The ID matches the one you received on `workflow_run.created` when the run began. With the Python SDK, reading from an open event stream named `stream`:

```python
for event in stream:
    match event.type:
        case "workflow_run.status_ended":
            print(f"Run {event.workflow_run_id} ended: {event.result.type}")
```

The field names are the same in the TypeScript SDK, where the log line is:

```typescript
console.log(`Run ${event.workflow_run_id} ended: ${event.result.type}`);
```